In MCP (Model Context Protocol) Sampling, where a server requests an LLM completion from the client, the server's preferences for model selection are typed `ModelPreferences`, and hints for that selection are typed `ModelHint`. Control over the model's tool selection belongs to `ToolChoice`, and sampling messages carry tool use in `ToolUseContent` blocks and tool results in `ToolResultContent` blocks. SEP-2577, the Final proposal created 2026-04-14, gives all five a `@deprecated` annotation and removes none of them for as long as the deprecation period lasts.